**Writing our release runbook. Of all the edits I could make to the callback list on a live Sign in with Claude app, which ones should I flag as "triggers Anthropic review"?**

Flag just one: adding a non-local redirect URI on a domain that is neither your homepage's proven domain nor the proven domain of a redirect URI you already registered. Both that new URI and the homepage must be on a proven domain, meaning one you verified with a DNS TXT record.

Note the side effects as well. The edit saves at once, and during the review people can usually still sign in, but they see your homepage's hostname in place of the app's name and logo. Sign in with Claude is in beta, so behavior can change.